Human judgment remains essential in finance, particularly for high-stakes work, and users should keep reviewing Claude's outputs to confirm that they meet their specifications. Anthropic gave this warning while describing AI for finance as "an active frontier." The caution was part of the company's February 5, 2026 article on Claude Opus 4.6 for finance, titled "Advancing finance with Claude Opus 4.6."